Input tokens climb faster than the visible chat in a dog-training advisor on Claude Sonnet 5.5, and the developer suspects that leftover reasoning is shrinking the room for answers or dulling them.

Claude Sonnet 5.5 is one of the models that keep thinking blocks, Claude's reasoning, from all earlier turns by default. Those kept blocks do occupy the context window and are billed as input, which explains the climb. They don't count toward `max_tokens`; only thinking from the current request does. Keeping them has no negative effect on model performance, and it allows prompt cache hits across the conversation. The advisor can keep sending the blocks back to the Claude API unchanged. If context window space becomes the tighter constraint, thinking block clearing changes the default, at the cost of a message cache miss from the cleared block on.